Seven of the 24 tools on one Claude marketplace listing concern watchlists. Their names cover listing and getting watchlists, creating, renaming and deleting them, and adding to or removing from them:

```
list_watchlists
get_watchlist
create_watchlist
rename_watchlist
delete_watchlist
add_to_watchlist
remove_from_watchlist
```

The listing that shows this group is the one for Quartr, a plugin that provides data on public companies.